A backup archive belonging to a veterinary clinic chain ends up in a shared folder that outsiders can open. Inside are two items from the software that connects Claude to the appointment server: an access token and a private key file. The developer wonders whether deleting the archive settles the matter.

It doesn't. For a Claude Enterprise MCP tunnel, the connect token plus a certificate's private key from the tunnel stack (the software the chain runs in its cluster or on its host) are all an intruder needs. Holding both, the intruder can run a proxy that Anthropic trusts and read the organization's requests. The compromise response therefore shuts the tunnel down and replaces it. An Owner or Primary Owner starts by archiving the tunnel, which is permanent, while the engineer who runs the stack starts by saving the logs.